**CreateDeployment request body (Claude Managed Agents)**

CreateDeployment defines a deployment, which fires sessions on a schedule, in Claude Managed Agents (beta, header `managed-agents-2026-04-01`). It requires `agent`, in the same shapes that CreateSession accepts, and `environment_id`. The body also takes `name`, `async_tools`, `initial_events` and `schedule`.

```json
{
  "name": "Weekly compliance scan",
  "agent": "agent_abc123",
  "environment_id": "env_abc123",
  "async_tools": { "type": "enabled" },
  "initial_events": [
    { "type": "user.message", "content": [{ "type": "text", "text": "Run the weekly compliance scan." }] }
  ],
  "schedule": { "type": "cron", "expression": "0 20 * * 5", "timezone": "America/New_York" }
}
```